Ruth leads a platform team that added company-wide checks to Claude Code, meant to run before it uses a tool or asks for permission. A teammate reports that the checks never fire, and Ruth finds this warning in his session:

```
Managed settings contain invalid entries, including PreToolUse/PermissionRequest hooks that are NOT loaded; fix or remove each entry:
```

Her checks are hooks, defined for the `PreToolUse` and `PermissionRequest` events in managed settings, the configuration that an organization applies to Claude Code. Some entries in those settings are invalid, and among them are hooks that Claude Code has not loaded, so Ruth shouldn't count on them being active. The remedy works entry by entry: she goes through each one listed after the colon and either corrects it or deletes it from the managed settings.